`StructuredOutputModel` is the interface that a PHP class implements to describe JSON for structured outputs in the Claude PHP SDK. When a property's type is another class implementing it, the schema gets a nested object at that property. Required status follows nullability: the SDK marks each non-nullable property as required and treats a nullable `?type` property as optional. Here `$venue` is a required nested object and `$theme` is optional.

```php
use Anthropic\Lib\Concerns\StructuredOutputModelTrait;
use Anthropic\Lib\Contracts\StructuredOutputModel;

class Venue implements StructuredOutputModel
{
    use StructuredOutputModelTrait;
    public string $city;
}

class Event implements StructuredOutputModel
{
    use StructuredOutputModelTrait;
    public Venue $venue;
    public ?string $theme;
}
```